Three client tools on the Claude API involve neither a choice between versions nor a beta header, because each is listed with exactly one `type`. As with every client tool, your application runs the calls using Anthropic's schema. The one that belongs to async tools is the wait tool, `wait_20261101`. The other two are the bash tool, `bash_20250124`, and the memory tool, `memory_20250818`.